**Fetching the text of an artifact through the Claude API compliance endpoints**

To read the actual words or code inside an artifact version, a client of the Claude API has to call the endpoint that serves content, because the metadata call will not supply it. A request to `GET /v1/compliance/apps/artifacts/{artifact_version_id}` (Get artifact metadata) describes the version only. The artifact text comes from that endpoint's sibling, the `/content` endpoint.